# Anti-patterns in hill-climbing a Claude-powered app

Hill-climbing (`/claude-api hillclimb`) changes an app round by round and scores each resulting variant on a fixed eval. The habits below damage either the result or the record of it.

### The private tiebreaker
*Habit:* calculating a new metric in a one-off script and choosing a winner on its strength.
*Correction:* once such a metric alters the pick, hold the recommendation. Build the metric into the runner's grader so that all rows include it, list it in `_state.json` under `metrics`, re-grade the variants that already exist in place, and regenerate both the report and the status table.

### The comparison told as a story
*Habit:* writing that one variant "answers more consistently across repeated runs" and leaving it there.
*Correction:* inter-rep consistency, like any figure computed across cases and not per row, belongs in `metrics.md` as a table comparing the variants. The full report viewer renders that table.

### Keeping the overfit edit
*Habit:* retaining a change because the train score (cases that the analyzer reads) improved, although the test score did not.
*Correction:* that gap signals overfitting to the cases that were read. Revert and try another angle.

### Patching over a regression
*Habit:* leaving in a round that scored worse even on train, hoping the next edit will compensate.
*Correction:* revert it first, and start the next round without it.

### The hard stop
*Habit:* quitting abruptly because the planned budget is nearly used.
*Correction:* the budget is guidance. When the score is still improving or a clear idea hasn't been tested, tell the user and propose extending.